**If I do just one thing to use Claude Cowork safely, what should it be?**

Choose carefully which folder you point Claude at. In Claude Cowork, that folder is the boundary for what Claude can read, what it can write and, once you confirm, what it can delete. Because it decides which files a mistake can reach, picking it is the single highest-leverage safety move you have.

Before starting a task, look inside the folder you plan to use and ask two things. Is there anything here that Claude shouldn't be able to reach? Is anything here irreplaceable and in need of a backup first? Move out or back up whatever those questions turn up.